Harder assignments become possible the longer Claude works with a team in its channel, because Claude picks up the styles and preferences of that team. A group using a workspace such as Slack can therefore raise the difficulty of what it asks for over time. This learning is a feature of Claude Tag, which Team and Enterprise accounts can use.